**What should I expect to see when I run `/imessage:configure` in Claude Code?**

Along with a Full Disk Access check, the iMessage plugin's skill tells Claude to read your access settings and report three things:

- the DM policy, meaning the rule for who can message the assistant directly, with one line on what it means
- the allowed senders, as a count and a list of their handles
- pending pairings, as a count with codes if there are any, shown only when the policy is `pairing`

Claude is then told to finish with a concrete next step based on your state. Without Full Disk Access, that step is how to grant it. With access granted and the `allowlist` policy, it suggests texting yourself. If someone is already allowed, the message is "Ready. Self-chat works; {N} other sender(s) allowed."